**Q: We've deployed our own Claude Code policy. What's left of `allowedWorkspaceFolders` in Claude Desktop's Code sessions?**

One part is guaranteed to remain. In Claude Desktop on 3P, `allowedWorkspaceFolders` reaches a Code session in two ways. First, it produces a filesystem sandbox for shell commands as managed policy, which overrides user and project settings but which your separate Claude Code policy can replace. Second, the folder roots are passed as `additionalDirectories` at launch, and that part always applies, independent of managed-settings precedence.

The filesystem sandbox has gaps: it doesn't run on every device, and even where it runs, hooks, local MCP servers, mods, and other processes run outside it.